The `/status` command is the check that the Claude Code MDM (mobile device management) examples README, in `examples/mdm` of the anthropics/claude-code repository, recommends for a managed settings deployment. The advice is to test on a single machine before deploying to a fleet and confirm that `/status` lists the source under **Setting sources**. The README gives two example entries, the first for macOS and the second for Windows:

```
Enterprise managed settings (plist)
Enterprise managed settings (HKLM)
```